Cuts that read as a director's choice, with a single voice carried through the whole video, are what a talking-avatar promo is said to gain when angle and framing shifts between segments are planned as deliberate cinematography. This claim of visual coherence is made by the UGC video pipeline of the QuickDesign skill, in the anthropics/claude-plugins-community repository, as one reason to prefer its multi-segment Seedance 2.0 method to older TTS + lipsync chains.